**Q: Since `entra_scope` takes a list, I can put scopes from two different APIs in the Claude Office add-in manifest and get one token for both, yes?**

No. In the claude-for-msft-365-install manifest, `entra_scope` does accept several scopes separated by commas or whitespace, but they must all target the same resource:

```
entra_scope=api://<guid>/use_llm,api://<guid>/admin
```

An access token has exactly one `aud` (audience), so MSAL cannot mint a token that spans two APIs. A value such as `api://torii/x,api://other/y` will either fail or silently honor just one. When the scopes share a resource, the Bearer token's `scp` claim holds them as a space-joined list. If you need every consented scope, `/.default` is preferred over listing them.